Diagnostic Questions is the name given to the math questions that the Eedi plugin, listed in the Claude marketplace, helps users find. According to Eedi's listing, these questions "go beyond right and wrong to reveal student thinking and deepen insights." The claim, then, is that a Diagnostic Question shows something about how a student is thinking, in addition to whether the answer was correct.